`APIStatusError.response`, `APIConnectionError.request`, and `response.http_response` / `.headers` / `.url` on raw responses are `httpx2` types in v1 of the Anthropic Python SDK. So is the `response=` argument that custom `http_client` event hooks receive. These objects have exactly the same attributes as their `httpx` counterparts in `0.x`. Only `isinstance` checks and type annotations that name `httpx.Response`, `httpx.Request` or `httpx.Headers` need to switch to `httpx2`.

```python
import anthropic
import httpx2


def log_failure(err: anthropic.APIStatusError) -> None:
    response: httpx2.Response = err.response
    print(response.status_code, response.headers.get("request-id"))
```